A GitHub App is required when a Claude custom connector uses a toolset or read-only URL of GitHub's remote MCP server. Register it in GitHub's developer settings with the callback URL `https://claude.ai/api/mcp/auth_callback`, then generate a client secret. Install the App on every organization or account whose repositories people need; installing on an organization needs approval from one of its admins. In the **Add custom connector** dialog, under **OAuth client**, choose your own OAuth client and enter the client ID and the secret. Without the secret GitHub issues no token, and sign-in fails.